**Now that my dice tool has an MCP App UI, I figured the plain text `content` in the result is redundant and I can delete it. Right?**

Keep it. An MCP App is interactive UI that your MCP server renders inside a Claude conversation, but not every host renders UI. In Claude's MCP Apps quickstart, the `roll_dice` tool returns both fields because each has a different reader:

```js
return {
  content: [{ type: 'text', text: `Rolled ${count}d${sides}: [${rolls.join(', ')}] total=${total}` }],
  structuredContent: { sides, count, rolls, total },
};
```

The UI reads `structuredContent` to draw the dice and show the total. The `content` text stays for hosts that don't render UI, since that is what text-only hosts read.